One prompt in, three distinct product descriptions out: a developer who wants several angles on a task without listing them beforehand can let an LLM pick the angles. In a sample run for an eco-friendly water bottle, a planning LLM decided at runtime on technical-specifications, lifestyle-emotional and benefit-practical subtasks, each with its own description. A separate worker call fulfilled each one, and the results were printed as Approach 1, 2 and 3. This design is the orchestrator-workers pattern, demonstrated in Python in the Claude Cookbook tutorial dated December 19, 2024.